Issues on the anthropics/ClaudeForFoundationModels repository are the channel for bug reports and feedback about Claude for Foundation Models, the beta Swift package that conforms Claude to the `LanguageModel` protocol of Apple's Foundation Models framework. Both kinds of report are welcome. The maintainers triage issues and address them on a best-effort basis, and the project does not accept external contributions.